**Decision guide: stop, flag or proceed in `supplier-escape-to-alternate-source`**

The `supplier-escape-to-alternate-source` skill in the Claude for Manufacturing plugin takes a defect traced to purchased material through to a request for quote (RFQ) for an alternate supplier. Its instructions give Claude a set response for each of five situations.

**Is the supplier-caused flag approved?** This flag records the determination that a named vendor caused the defect. If it arrives unapproved, the chain blocks, and Claude reports the flag as needing an owner.

**Is the supplier the leading root-cause candidate?** Evidence sometimes points at the supplier while a different cause leads. The flag carries two fields for this case, `is_leading_candidate` and `competing_candidates`. Sourcing goes ahead, but only as an exploratory search, and it must be labelled as one.

**Is ITAR or export-controlled data involved?** If so, a blocking gate applies. Its position matters: the gate comes before the package is assembled, not before it is sent.

**Does the drawing revision in the document library match the ERP?** A disagreement is a hard stop at step 4, the step that builds the RFQ package. The skill describes sending the wrong revision as "the classic expensive error this exists to prevent."

**Is there only one qualified supplier for the part?** Claude is told to flag this loudly. Single sourcing is itself the finding, and it is usually more urgent than the package in which it turned up.

| Situation | Response |
|---|---|
| Flag unapproved | Block and report as needing an owner |
| Supplier is not the leading candidate | Proceed, labelled exploratory |
| ITAR or export-controlled data | Block before assembly |
| Library and ERP revisions differ | Hard stop at step 4 |
| One qualified supplier | Flag loudly |